Before launch, a real-estate listings startup decides that its neighborhood-guide agent should read only a handful of city websites. The agent's tools run in the startup's VPC, so an engineer drafts a firewall allowlist and considers the job finished.

The allowlist covers only part of the traffic. In a Claude Managed Agents self-hosted environment, the sandbox's egress is whatever the VPC or firewall allows, which governs things like a download started from bash. The `web_search` and `web_fetch` tools are the exception. They execute on Anthropic's servers in both `self_hosted` and `cloud` environments, so their requests never pass through the startup's network.

Those two tools are limited in the agent toolset. The engineer sets `allowed_domains` on each of them to the city sites, or uses `blocked_domains` to exclude particular sites. If the agent needs no web access through them, both can be turned off.